YAML frontmatter is the block at the top of a file from which several Claude Code file types read their configuration. Skills, command files, subagents, output styles, and rules all use it, and each type accepts its own set of fields. Rules have the smallest set: a `rules/*.md` file, which holds topic-scoped instructions, accepts only one frontmatter field, `paths`.